**Q: With thinking on, time to first token isn't the moment a user sees text, is it? How does the Claude Cookbooks latency notebook handle that?**

That's right. When a model call thinks before it writes, its first token is a thinking token, and nothing readable reaches the client at that moment. The `call_first_token_secs` field in `sweep.jsonl` and `baseline.jsonl` measures time to that first generated token, thinking included.

The Claude Cookbooks latency optimization notebook therefore estimates a task's first visible token. It does this by adding the first call's thinking, at that call's own rate of output. The files record the thinking part of each call's output tokens in `call_thinking_tokens`. In the final run, `race.jsonl`, seconds to the first text or tool call were measured directly as `call_first_visible_secs`.